`User-Agent: Claude-Platform` is a header on every OpenTelemetry delivery request that the Claude API sends to a destination. A destination tells the API the OTLP endpoint of an observability platform and how to authenticate with it. Each request that carries spans to that endpoint includes the line:

```
User-Agent: Claude-Platform
```